`litigation-legal`, the Litigation Counsel Plugin in Anthropic's anthropics/claude-for-legal repository, is built for counsel who own many matters at once, most of which are run by outside firms. Its README describes it as "a thinking partner, not a matter management system." For a team that already has LawVu, SimpleLegal or Onit, the plugin does not replace that tool. It sits alongside it as the lawyer's structured reasoning layer.